**One bucket, one choice, two kinds of file**

Splitting a workspace's Transcripts into one bucket and its Safety Cases into another isn't possible, and neither is taking just one of the two. Both land in the same bucket. Before selecting that bucket for the workspace, check that it can receive these files. This is how customer-owned storage works in Enterprise Frontier Safeguards (EFS), a beta feature that stores data in a bucket in your own cloud account.